**Building a video app with your own interface on Zoom's infrastructure**

A developer who wants a video application that carries their own branding and interface, with complete control over the UI, can still run it on Zoom's infrastructure by using the Zoom Video SDK. Claude's partner-built Zoom plugin, published in the GitHub repository `anthropics/knowledge-work-plugins`, addresses this case in a use-case page titled "Custom Video." For that kind of project, the page names `zoom-video-sdk` as the primary skill to use.